The nuovi-prezzi skill in the Plintify plugin for Claude concerns new prices set in corso d'opera, meaning while the works are in progress. According to Plintify's Claude marketplace listing, it analyses each new price starting from elementary prices with their source, and includes overheads (spese generali), profit (utile) and any discount (ribasso). The skill also covers the draft of the verbale di concordamento, the agreement report.